The static method `fromString()` on `Anthropic\Core\FileParam` takes three things: the content itself, a name for the file, and a `contentType:`. It returns a value suitable for the `file:` argument of `$client->files->upload()`, the Anthropic PHP SDK call that adds a file to the Claude Files API. It is meant for content already in memory. `$client->files` works without a beta header in SDK 0.43.0 or later.

```php
use Anthropic\Core\FileParam;

$file = $client->files->upload(
    file: FileParam::fromString($content, 'name.txt', contentType: 'text/plain'),
);
```